**If an agent identity token from our self-hosted Claude Managed Agents server has a good signature and the right `aud`, can my gateway just let it through? They're all our agents anyway.**

No. The author of any agent can ask for a token for your gateway's audience, so a valid token with the correct `aud` doesn't show that this particular agent should have access. Accept the request only if one of your access rules allows the token's `agent_id` claim.

`agent_id` is the agent's ID in the API, such as `agent_011CYm1BLqPXpQRk5khsSXrs`, and it's the claim to build each agent's rules on. Remember subagents as well: they need rules for their own IDs, so add one for each subagent that should be able to reach the gateway.